**My log-query tool returns huge dumps and Claude needs three lines of them. Options?**

*Chatty version: I'm on the Claude API with ordinary tool use, each query dumps a wall of text into the conversation, and I'm watching tokens evaporate. Is there a better pattern?*

Programmatic tool calling fits this. Claude writes a script that runs in the code execution container and invokes your tool from there; the raw result goes to the script, which can filter it, and only the final output reaches Claude. Large intermediate results that should be trimmed before they hit the context window are one of two cases for choosing it over standard tool use. The other is chaining many tool calls, because standard tool use makes each call a round trip that adds latency and tokens.